**Total beginner here. Once the Alma nutrition app is connected to Claude, can I ask about what I've really been eating, not just nutrition in general?**

Yes. Alma is an AI nutrition coach, and its Claude marketplace listing says that with Alma connected you can ask Claude questions about your actual diet. The listing makes two further claims: you can get personalized guidance, and you can close nutritional gaps faster. The basis it gives is that your nutrition context from Alma, including the meals you have logged and your nutrient gaps, comes into the conversation. In the listing's words: "Ask Claude questions about your actual diet, get personalized guidance, and close nutritional gaps faster."